**Questions and answers: Claude Desktop changes from the week of December 14–18, 2026**

*A Code session is no longer listed in Claude Desktop. Can it be brought back?*

Claude Desktop now offers Find missing sessions for this case. The control is on the page that lists all of a user's Code sessions, and it restores sessions on that computer that disappeared from the list.

*Can a session be pointed at a different folder?*

An SSH session or a WSL session can, provided that it has no worktree. WSL stands for Windows Subsystem for Linux. Claude Desktop gives two ways to make the move: Change folder… and the `/cd` command.

*What does "Claude Desktop on third-party (3P)" mean?*

It is the name for Claude Desktop when Claude runs through a provider that the organization selects. Amazon Bedrock is one example of such a provider.

*What changed for sign-in on 3P?*

Admins gained the ability to let sign-in carry on in the browser if the operating system's account broker is absent or fails.

*Which sign-ins does that fallback cover?*

It covers those made with Microsoft Entra ID through the operating system's account broker. The destination can be the organization's LLM gateway or the organization's proxy for Amazon Bedrock.

*Who acts in each case?*

Find missing sessions and the folder move were announced for developers. The browser fallback was announced for admins of organizations that use Claude Desktop on 3P.